For Claude Code in the Claude Desktop app to follow a pull request and report how its CI checks are doing, your machine needs a GitHub command-line tool that is both installed and logged in. The tool that PR monitoring requires is the GitHub CLI (`gh`), which is available from cli.github.com.